**Q: Checking my understanding before I write some Terraform: the permission policy on an agent's web search tool comes in three forms, and none of them has any fields inside. Have I got that right for the Anthropic provider?**

That's right. The `anthropic_beta_agents` data source in the Anthropic Terraform provider reports the permission policy for tool execution of web search at this path:

```
items.tools.agent_toolset_20260401.configs.web_search.permission_policy
```

Beneath it are three nested variants: `always_allow`, `always_ask` and `auto`. All three are read-only, and none has attributes of its own, so there is nothing further to read inside any of them. The `web_fetch` and `write` tool configurations in the same toolset have a `permission_policy` with the same three variants.